"No copy-pasting, no switching tabs. Just ask." That claim describes a way for Claude to reach a user's recorded meetings, transcripts, scratchpad notes, calendar events and action items without the user moving the content into the conversation by hand. It comes from the Claude marketplace listing for Wispr Flow, and it applies after the user connects Wispr Flow to Claude.